An agency's technical lead is moving an automated job from one client's workspace to another's. He has to see which workspaces the job's account is tied to, attach the new one and detach the old one.

The Claude API beta reference gives three endpoints for a service account's workspaces:

```
GET    /v1/organizations/service_accounts/{service_account_id}/workspaces
POST   /v1/organizations/service_accounts/{service_account_id}/workspaces
DELETE /v1/organizations/service_accounts/{service_account_id}/workspaces/{workspace_id}
```

The `GET` (List Workspaces For Service Account) shows the current set. The `POST` on that path (Add Workspace To Service Account) adds one. The `DELETE` (Remove Workspace From Service Account) names the workspace by ID at the end of the path.

Admin API keys are not accepted for any of the three. He needs an OAuth access token with the `org:admin` scope, from `ant auth login --scope org:admin` or a workload identity federation rule.